**`"clear_at": "next_user_message"` in a full example (beta)**

`clear_at` set to `"next_user_message"` makes a `role: "system"` message turn-scoped, so Claude reads it as a reminder for one turn:

```json
{
  "role": "system",
  "clear_at": "next_user_message",
  "content": "Run the linter before you report that a task is done."
}
```

The Claude API requires the beta header `mid-conversation-system-clear-at-2026-08-21` for this. If the header isn't sent, the alternative is an ordinary system message that stays where it was added. Such a message never clears, which means reminders pile up as the conversation grows.